**Sending a version or beta values when reading a review notice**

A request that reads one review notice (a message Anthropic sent to an organization) through the Claude API can carry a version string, an array of AnthropicBeta values, or both, and neither is required. The call in question is the beta Compliance endpoint Get Review Notice, `GET /v1/compliance/review/notices/{notice_id}`. The array goes in the `anthropic-beta` header, and the string goes in the `anthropic-version` header, as in this curl option:

```bash
-H 'anthropic-version: 2026-10-21'
```